Agents, builds and untrusted code are workloads that can be run in a Linux virtual machine (VM) that is isolated and exists only for a short time. A cloud provider listed in the Claude Marketplace supplies such VMs, calls them sandboxes, and says it takes seconds to create them. That provider is Railway, which labels its offering agentic cloud infrastructure.